**`kubectl logs deploy/mcp-tunnel` with the `-c` flag**

`kubectl -n mcp-tunnel logs deploy/mcp-tunnel` reads pod logs from the Deployment that the Anthropic Helm chart installs for MCP tunnels on Claude Platform, which are in research preview. Its `-c` flag selects a container: `mcp-proxy` for the proxy, or `cloudflared` for cloudflared. Read both when end-to-end verification from a Managed Agent session or a Messages API request fails.

```bash
kubectl -n mcp-tunnel logs deploy/mcp-tunnel -c mcp-proxy
kubectl -n mcp-tunnel logs deploy/mcp-tunnel -c cloudflared
```